**My MCP client got the list of resources back from a server. How do I fetch the contents of one of them?**

Send a `resources/read` request. In the Model Context Protocol (MCP) 2026-07-28 schema its type is `ReadResourceRequest`, and it goes from the client to the server to read a specific resource URI. It is a JSON-RPC request with four required members:

```ts
interface ReadResourceRequest {
  jsonrpc: "2.0";
  id: RequestId;
  method: "resources/read";
  params: ReadResourceRequestParams;
}
```

On the generic `JSONRPCRequest`, `params` is optional, but `resources/read` overrides that and requires it. The `ReadResourceRequestParams` object is where you put the `uri` of the resource you want, such as `file:///project/src/main.rs`, along with the required `_meta` object.